**Layerz: Financial Models, a Claude marketplace plugin**

Layerz: Financial Models is a plugin for financial planning, listed in the Claude marketplace at claude.com/marketplace/plugins/layerz. With it, an agent builds four kinds of planning work: budgets, forecasts, business plans and cash flow plans. The agent both builds these plans and keeps them as live financial models.

The listing names four components of such a model: items, formulas, dependencies and scenarios. A budget made with Layerz is therefore held as a set of items together with the formulas, dependencies and scenarios that go with them.

The plugin is arranged in two layers. Underneath is the Layerz MCP server (MCP stands for Model Context Protocol), which is hosted. On top of that server sit five skills, which the plugin provides:

1. first session
2. business plan
3. monthly close
4. scenarios and cash
5. review and fix

One skill, business plan, shares its name with one of the four kinds of plan that the agent builds.

The marketplace listing makes two further claims about the resulting models. The first is that they are versioned. The second concerns output: the models are exported to standard Excel, and the export has live formulas. Formulas thus appear at both ends of the Layerz description, as a component of the model that the agent keeps and as a property of the Excel export.